Reading request logs for a build-automation agent, Gustav is puzzled. He changed the agent's available tools three times in one loop pass but sees a single new message, and a change made at the very end never appears.

Both follow from how `BetaToolRunner`, the Anthropic TypeScript SDK's tool runner, delivers `addTools()` and `removeTools()` changes under the `inline-tools-2026-09-15` beta:

- Changes made while handling a message are sent together as one `role: "system"` message, in the order they were made, right after that turn's tool results.
- Changes made before iterating follow the initial messages.
- After a paused turn (`pause_turn`), the turn is sent back as it came, and the changes go out with the request after that.
- Changes still waiting when the run ends are never sent.

Gustav's three changes were bundled into one system message, and his last change was still waiting when the run finished.